Developers at a game studio already reach Microsoft Foundry from the terminal through the studio's proxy, using Claude Code. Their platform lead is now rolling out the desktop app and wonders whether the proxy address needs a different format or a trimmed path.

It needs no change. In Claude Desktop on 3P, the form of Claude Desktop that uses a third-party inference provider, the key `inferenceFoundryBaseUrl` (version 2.110.0 onward) accepts the same value that Claude Code gets in `ANTHROPIC_FOUNDRY_BASE_URL`. If the developers' variable holds `https://llm-gateway.example.com/foundry`, the platform lead enters that exact URL, path included, in the **Azure AI Foundry base URL** field.

Two conditions still apply: `inferenceFoundryResource` must be set and should name the resource behind the proxy, and the URL should point only at a proxy that the studio operates, because requests carry the Foundry credential.